**"Change a default" in Claude Code**

"Change a default" is the Claude Code remedy for a session that produced the correct result at too high a cost. The cost can take three forms: more time, more tokens or more permission prompts than the task was worth. It differs from the remedies for wrong or unfinished work, which are telling Claude what it can't see, giving it a check to run, and enforcing rules through configuration.